**"Using vision with tools" (Claude Cookbook recipe)**

"Using vision with tools" is a Claude Cookbook recipe by Alex Albert, published on May 15, 2024. It combines two Claude API capabilities: vision, meaning Claude reads an image included in a message, and tool use, meaning Claude responds by calling a tool the developer has defined. Together they extract structured data from an image. The worked example, written in Python with the `anthropic` library and the model `claude-opus-5-5`, takes a picture of a nutrition label and pulls out its nutrition information through a custom tool named `print_nutrition_info`.